The playground plugin, found in the GitHub repository anthropics/claude-plugins-official, creates interactive HTML playgrounds. A playground is a self-contained, single-file explorer with three parts: interactive controls on one side, a live preview on the other, and a prompt output at the bottom with a copy button. The user adjusts the controls, explores the result visually, and then copies the generated prompt back into Claude.